Turning off telemetry, nonessential traffic or feature flags stopped being a barrier to Code Mode in Claude Code 2.1.329, which now starts in those setups too; administrators who want it to stay off can do that through managed settings. Enabling OpenTelemetry events and metrics is also compatible with it from that release on, with events sent for every tool call that the code makes. With tracing enabled, however, Code Mode remains off.